**`confirm(context: BetaConfirmContext)`: what to show the approver**

The `confirm` callback of `browser_toolset_20260801` in the Anthropic Python SDK (used through `client.beta.messages`) should show the approving person the member tool, the page and the input. Escape every invisible character, in `tab_url` too: the model may be relaying page content, and what the approver reads must be what runs. `json.dumps` escapes every non-ASCII and control character.

```py
import json
from anthropic.tools.browser import BetaConfirmContext

def confirm(context: BetaConfirmContext) -> bool:
    if context.member not in {"javascript_exec", "file_upload"}:
        return True
    # ask_user is how you ask a person
    page = json.dumps(context.tab_url) if context.tab_url else "an unknown page"
    return ask_user(f"Allow {context.member} on {page}?\n{json.dumps(context.input.to_dict(), indent=2)}")
```